**Our endpoint security flagged Claude Code writing to `/proc/self/mem` on a Linux server. Should we be alarmed, or is that normal?**

It is expected behavior as of Claude Desktop v19.28495.1 (2026-12-15), on third-party (3P) installs without the Admin Console. That release changed Claude Code on Linux SSH hosts and in WSL so that it writes once to its own process memory, `/proc/self/mem`, as it starts.

So the pattern to expect is a single write, at startup, to Claude Code's own process. If your endpoint security reports that write, allow it for Claude Code.